The EFS beta on Amazon Bedrock comes with a caveat about documentation. For as long as Enterprise Frontier Safeguards (EFS) is in beta there, some controls can differ from Anthropic's description in its EFS guide, and data retention can differ too. AWS is the contact for details on what those differences are, which matches its role as the route for EFS access and setup on Bedrock.